**How Claude gets a document's text from the example MCP server**

To fetch a whole document from the Claude Academy example server (MCP Python SDK version 1), Claude supplies one string argument, `doc_id`. The function body first confirms that the ID exists in the in-memory `docs` dictionary, then hands back the stored content in full:

```python
if doc_id not in docs:
    raise ValueError(f"Doc with id {doc_id} not found")

return docs[doc_id]
```

This logic lives in the Python function `read_document`, which the `@mcp.tool` decorator registers under the tool name `read_doc_contents`.